To stop a stray API key from shifting a customer's usage onto your own bill, add protection to every request. The situation arises in Linked billing, under the Claude Platform OAuth beta, when `ANTHROPIC_API_KEY` may be present in a process that should call Claude with the customer's OAuth access token. Send all three of these together, each time:

- the header `anthropic-user-profile-id`, which names the customer
- `billing_policy` with `bill_to: "user_profile"`
- the beta header `user-profiles-billing-2026-10-01`